**One kind of event survives the off period**

A developer at a translation agency runs a nightly collector that pulls events about the agency's Claude organization. An admin turned recording off for a week. The developer assumes everything from that week is gone and is about to mark the whole range as lost.

The agency is enrolled in Access Transparency, and those events are treated differently from ordinary activity. For an enrolled organization, Access Transparency events are still recorded while the Compliance API is off, but the organization can't read them during that time. After the Compliance API is back on, the Activity Feed, the Compliance API's event stream at `GET /v1/compliance/activities`, returns them.

So the collector should query the feed again once the **Compliance API** toggle is on, and pick up that week's Access Transparency events. Ordinary Activity Feed activity from the same week was never recorded and can't be recovered.